**Sample data in a Verified review test account**

A test account for Verified review of a Claude connector should be filled with sample data, not left empty. Verified review is the Claude connectors directory review that includes a hands-on test, and the data lets reviewers exercise real functionality. They can list real records, search real data, and run write tools on real resources. The account itself should be a test or sandbox one, never a real customer's.